Writers at a game studio use a quest-dialogue tool on `claude-sonnet-5-5` and fix typos directly in Claude's replies, which overwrites the saved history. After one refused turn is finished by a second model, the developer also plans to drop the beta setting, since the handoff is over.

Both habits break the rules of Resumable Messages, the beta feature that lets another model take over a refused turn. Once the takeover has happened, each later request has two duties. It returns every complete content block exactly as the Claude API delivered it, including the refused model's blocks and the `fallback` block that opens the other model's output. It also still carries the `resumption-2026-10-08` beta header.

The tool should save writers' edits in a separate copy and build `messages` from the untouched blocks. Only complete blocks count: the other model never sees an incomplete block, which comes off the display.